**Q: I always thought prompt caching covered just the one user message I tag. In a multi-turn chat, do Claude's own earlier replies get left out?**

They're included. A prompt cache breakpoint, set with `"cache_control": {"type": "ephemeral"}` on a block, isn't limited to the message that holds it. Breakpoints span messages: everything up to the breakpoint is cached, and that covers assistant messages as well as user messages.

Suppose a conversation has a user message, Claude's reply, and a second user message. A breakpoint on a block in that second user message caches the work for all three. The usual condition still applies, though. A follow-up request reads from the cache only if the content up to and including the breakpoint is identical, so an edited assistant turn prevents the match.